Python 3.10 is the minimum version for release 1.x of the `anthropic` Python SDK for the Claude API. A project upgrading from 0.x therefore has to find every place that still declares or tests 3.9. A manifest can do it with a line like this:

```toml
requires-python = ">=3.9"
```

The same declaration can also sit in CI config, `tox.ini`, `noxfile.py`, `.python-version` or a `Dockerfile`. On 3.9, `pip` keeps resolving the last 0.x release. The search terms that locate these leftovers are `3.9`, `py39`, `python-version`, `python_requires` and `requires-python`.